**Who is in charge of my Claude for Education account?**

*New grad student here. I log in to Claude through my university's Claude for Education setup, and I'm not sure who actually runs the account. Is it me, since it has my name on it?*

The account is managed by the Primary Owner, a role that your university's organization designates. That Primary Owner manages your Claude for Education account and all the data associated with it. This follows from the kind of product it is: Claude for Education is a commercial product, and your account is tied to your university's partnership with Anthropic. For questions about how your particular account is handled, your university's administrators are the people to contact.